**The `command` field of a plugin LSP server**

`command` in a Claude Code plugin's LSP server entry names the language server binary, such as `gopls`. Claude Code starts that binary by name from the user's `PATH`. The plugin only configures the connection and does not install the binary. When the binary isn't found, the server fails to start, and running `claude --debug` logs:

```text
LSP server <name> failed to start
```